Priya maintains her company's collection of plugins in a public GitHub repository. She wants to know whether the collection would load into claude.ai, but she does not want to hook up a half-finished version just to find out.

The Plugins API has a dry run for this: Validate Plugin Marketplace Repository, called as `POST /v1/organizations/plugin_marketplaces/validate_repository`. It checks whether a plugin marketplace held in a public GitHub repository would synchronize into claude.ai, and it neither connects nor stores the marketplace. Priya sends the repository's address in the `repository_url` body parameter and reads the report that comes back.

If her marketplace directory existed only as a `.zip`, the right call would be Validate Plugin Marketplace Archive instead. The Plugins API is limited to Claude Enterprise organizations; Claude Platform (Claude Console) organizations and organizations with HIPAA readiness enabled cannot use it.